Worried about duplicate cards, the developer of a PHP horoscope site adds logic to ignore a "second opening event" in case a backup model replaces Claude mid-answer. The page creates a new card each time a streamed message begins.

No second opening event arrives. With `RefusalFallbackMiddleware`, the beta client-side fallback middleware in the Claude PHP SDK, the fallback model's events are added to the stream that is already open. The caller sees a single `message_start`, a `fallback` block at each handover to another model, and `usage.iterations` in the final `message_delta`.

The site can therefore open one card on `message_start`, watch for `fallback` blocks if it wants to note a model change, and read `usage.iterations` at the end. This applies to streamed Create a Message calls made through the beta namespace, which the PHP clients for Amazon Bedrock (`bedrock-mantle`) and Microsoft Foundry don't have.